Pinning down which earnings period is the latest comes first in an earnings update. Claude is told to search for the newest release, work out the company's fiscal calendar, clear a mandatory verification and recognize naming variations. These tasks make up Step 1 of Earnings Data Collection, a phase estimated to take 30-60 minutes, which is Phase 1 of the workflow in the earnings-analysis skill of Anthropic's anthropics/financial-services repository.